The Claude Science plugins contain the skills and connectors through which Claude Science in Claude reaches scientific databases. This differs from the old Claude Science desktop app, which has closed. That app offered scientific databases as featured connectors, and those connectors were on by default.